A founder with a small team wonders how long it takes to get an AI assistant from an idea to something customers can use. Vapi's timeline for Composer, its agent for building voice agents by conversation, gives one reference point. CEO Jordan Dearsley built the first working prototype in a single evening on the Claude Agent SDK, a collection of tools that helps developers build agents on top of Claude Code. The SDK reduced the agent-loop and context-management code the team had to write. "That let us move faster, and it let us reach a level of agentic reliability earlier than we would have otherwise," Dearsley said. Going from that overnight build to general availability took 2.5 months, with five engineers led by Dev Seth, Manager, Product Engineering.